**Pulling usage and spend through the SDK**

*Last I checked, Anthropic usage and cost reports needed raw HTTP because the SDK didn't have them. Still true? I'd rather not hand-roll requests.*

That holds only for the legacy reports (`GET /v1/organizations/usage_report/messages` and `GET /v1/organizations/cost_report`), which are still supported but aren't in the SDKs. Usage and cost analytics, currently in beta, do have SDK support. They are served at `/v1/organizations/analytics/usage` and `/v1/organizations/analytics/cost`. In Python, call the `list` method of `client.beta.organization.analytics.usage` or `client.beta.organization.analytics.cost`.

The `ant` CLI command names are:

```bash
ant beta:organization:analytics:usage list
ant beta:organization:analytics:cost list
```

This Usage and Cost Analytics API serves Console and Claude Enterprise organizations alike. It shares the `.analytics` accessor with the Claude Enterprise Analytics API, which is a separate API.